**I copied my working Bedrock `assume_role` block onto a Mantle upstream, and now the Claude apps gateway dies with `Unrecognized key(s) in object: 'assume_role'`. Is it unsupported on Mantle?**

It's supported, but your gateway is too old. On a `mantle` upstream (Amazon Bedrock's Mantle endpoint), `assume_role` requires a gateway running Claude Code v2.1.318 or later, and earlier versions exit at startup with that message. A `bedrock` upstream accepts the block from v2.1.281, which is why it can work there and fail here.

After upgrading, the optional block takes the same keys as on `bedrock`, including `session_name` for per-developer cost attribution. Grant Mantle's IAM actions to the role.

```yaml
upstreams:
  - provider: mantle
    region: us-east-1
    models: [claude-haiku-4-5]
    auth: {}
    assume_role:
      role_arn: arn:aws:iam::123456789012:role/claude-gateway-bedrock-user
      session_name: email
```